**Does a single memory in the Claude Memory Stores API have one URL for reading, editing and removing it? I'm writing a client wrapper and assumed so.**

Your assumption holds. In the Claude Memory Stores beta API, an individual memory is addressed at `/v1/memory_stores/{memory_store_id}/memories/{memory_id}`, and three HTTP methods act on that path. GET retrieves the memory, POST updates it, and DELETE deletes it:

```
GET    /v1/memory_stores/{memory_store_id}/memories/{memory_id}
POST   /v1/memory_stores/{memory_store_id}/memories/{memory_id}
DELETE /v1/memory_stores/{memory_store_id}/memories/{memory_id}
```

Your wrapper will need two identifiers for each call: `{memory_store_id}` for the store and `{memory_id}` for the memory inside it. The update method is POST, which matches the method used to update a memory store.